**`PostToolUseHookSpecificOutput` (Claude Agent SDK, Python)**

`PostToolUseHookSpecificOutput` is the event-specific return type for `PostToolUse` hook callbacks, placed under the `hookSpecificOutput` key. Its `hookEventName` is `"PostToolUse"`, and three further fields are optional: `additionalContext`, `updatedToolOutput` and `updatedMCPToolOutput`. The last one applies only to MCP (Model Context Protocol) tools. `updatedToolOutput` works for all tools and is the preferred choice.

```python
class PostToolUseHookSpecificOutput(TypedDict):
    hookEventName: Literal["PostToolUse"]
    additionalContext: NotRequired[str]
    updatedToolOutput: NotRequired[Any]
    updatedMCPToolOutput: NotRequired[Any]
```